Hannah administers a university lab's Claude organization and reaches for the same Admin API key whenever she scripts organization tasks. This time, changing the storage bucket for the lab's Google Cloud project returns `403`.

The Claude API beta endpoint Update Google-Managed Project Data Controls, `POST /v1/organizations/providers/google/projects/{project_number}/data_controls`, rejects an Admin API key with a `403` error. It requires a credential that identifies a user or a service account, and two kinds qualify:

- An OAuth access token with the `org:admin` scope.
- An organization-scoped API key that belongs to a user or service account whose organization role can update these controls. The `admin`, `owner` and `primary_owner` roles can.

Because Hannah holds the `owner` role, an organization-scoped API key that belongs to her works. For an unattended script she can use one belonging to a service account with the `admin` role. An example request passes the credential as `Authorization: Bearer $ANTHROPIC_API_KEY`.